Two founders are sketching a desktop coding assistant they expect to ship for several years. Their design has the app tell each server which project folders are open and has servers stream diagnostic messages back. In the Model Context Protocol (MCP), those are Roots and Logging.

Both features have an expiry risk. SEP-2577, created on 2026-04-14 and now Final, deprecated Roots, Sampling and Logging and stated that MCP specification versions released more than one year after the deprecating version's release MAY remove them entirely. The word is MAY, so removal after that point is permitted rather than scheduled. The proposal also said that new implementations SHOULD NOT add support for the deprecated features unless needed for backward compatibility with existing counterparts. The founders leave both features out of the core design and add them only if a server they must support requires them.